The `ant` CLI worker is what runs inside each sandbox pod that the `cma-sandboxes` Helm chart starts for Claude Managed Agents (beta) on Kubernetes. Two limits on features come with these pods. Memory stores work in them, with the default sync settings. Custom tools are not supported in them.